An independent game developer, Oksana, looks after three computers besides her laptop: a Windows tower for builds, a Mac in her studio, and a Linux server for her multiplayer backend. She would like Claude Code to work on each of them from the Claude Desktop app, and she suspects that only the Linux box will qualify.

All three operating systems are supported. SSH sessions in the Code tab of Claude Desktop run Claude Code on a remote machine that the user manages, and Anthropic states that the remote machine can run Linux, macOS, or Windows.

To connect to one, Oksana opens the environment selector under the prompt box, selects "Add SSH connection" (it may be under "Other machines"), and picks a folder on that machine. She needs a Pro, Max, Ultra, Team, or Enterprise plan.